A data engineer has to load lab instrument results into a database. The files he receives are nested JSON, and his tables need plain rows and columns.

The files are in ASM, a format that is semantically rich but hierarchical. For this job, the flattening guide of the instrument-data-to-allotrope skill (in the bio-research plugin, `anthropics/knowledge-work-plugins` repository) supplies a Python function built on the `json` and `pandas` libraries:

```python
import json
import pandas as pd

def flatten_asm(asm_dict, technique="cell-counting"):
```

Its first argument, `asm_dict`, is the parsed ASM JSON rather than a file path. The second, `technique`, is the ASM technique type and defaults to `"cell-counting"`. The function collects rows in a list and ends with `return pd.DataFrame(rows)`, so the engineer gets a pandas DataFrame with one row per measurement. That shape follows the guide's core principle: each measurement is a row, with metadata repeated per row.